**Keeping an incomplete shift out of gross pay**

If a shift shows a start time and no end time, the true hours have to come from the business owner. Until they do, the hours are marked unknown, none of that shift counts toward the employee's gross pay, and the owner receives a direct question such as "What did he actually work?" Claude follows these instructions under payroll-prep, a skill in Anthropic's Small Business plugin, whose example involves Marcus clocking in at 6:40 AM on Thursday 3/12 with no clock-out recorded.